With nothing pre-allowed, the permission mode determines how Claude Code treats every new host that a sandboxed command tries to reach. To approve hosts ahead of time and skip the sandbox's prompt for them, write them into a string array in a settings file. Plain domains, wildcard patterns such as `*.example.com`, and IP literals are all accepted, and any of them can carry a `:port` suffix. That array is `allowedDomains` under `sandbox.network`, and it has no value until you give it one.